Provenance was a feature of the Claude Science desktop app, which has closed. Its counterpart in Claude Science in Claude is **Details**. Open a figure or a table, select **Details**, and you can see the code and the packages behind that figure or table.